"Manage", next to **Your memory** in **Settings > Your Claude**, is where people on Claude's legacy memory experience add specific information to memory. In the older Settings layout, the equivalent is "View and manage memory" in **Settings > Capabilities**. From either place, you add the information as an edit. The legacy experience is still used by a small number of Team and Enterprise organizations, and this route helps when a memory import did not retain a detail.